High generality alone can give a basic science project substantial impact, according to the Optimization Function Selection skill in Anthropic's bio-research plugin. The case it uses to show this rates only MEDIUM on learning, being the mechanism of one quality control system, yet rates HIGH on generality because translation is universal. "Updates our understanding of translation quality control" is the wording the skill proposes for communicating it, and the example is ribosome stalling.